An autonomy system reminder addresses the occasional case where Claude Fable 5, deep into a long session, ends its turn before the work is done. It tells the model that the user is not watching in real time and cannot answer mid-task, and that reversible actions following from the original request go ahead without asking. It adds a check on the last paragraph: a plan, question, list of next steps or promise about undone work means doing that work now with tool calls. The turn ends only on completion or when blocked on input only the user can provide.